Views of a Claude chat snapshot show up in the Compliance API activity feed whether the viewer was authenticated or reached the snapshot publicly without authenticating. Each view record identifies the snapshot through the required `claude_chat_snapshot_id`; the chat's ID, `claude_chat_id`, might be omitted or null. Both kinds of view share one type name, `claude_chat_snapshot_viewed`:

```
GET /v1/compliance/activities?activity_types[]=claude_chat_snapshot_viewed
```